`permissions.deny` is the Claude Code setting that lists the tool uses Claude Code blocks. Its value is an array of permission rule strings, each written as `Tool` or `Tool(specifier)`, and it is unset by default. The key can go in any settings file: user (`~/.claude/settings.json`), project (`.claude/settings.json`), local (`.claude/settings.local.json`) or the managed settings that an organization deploys. The `--disallowedTools` flag adds further deny rules for a single session, alongside whatever the key holds.

```json
{
  "permissions": {
    "deny": ["Bash(curl *)"]
  }
}
```